A probabilist once saw a good proof strategy discarded because someone restated its key lemma without an assumption and then found a counterexample. She asks whether an automated search could repeat that mistake. The math-proof plugin's siege skill (`/math-proof:siege`) addresses it from round ESC_ROUND on, when its judge names the missing statement, the one unproved step in the derivation of the goal. That statement must be self-contained: every quantifier, every object defined, and every hypothesis of the problem it may use. A statement stripped of a needed hypothesis becomes false, and its refutation then discredits a sound line. It may carry restrictions of its own only if the derivation shows, citing PROVED entries, that everything outside them is settled. Otherwise it is a special case, not the missing statement.